**Design note: an internal customer dashboard for Claude Platform OAuth linked billing (beta)**

**Purpose.** Support staff at a company that owns an OAuth app want to see each linked customer's usage and link state. A linked customer is one whose Claude organization has a connection to a user profile in the company's organization.

**Starting point.** The Claude Console already covers part of this. Its User profiles page gives **Requests**, **Tokens** and **Your spend** per profile for the last 28 days, with 7, 28 and 90 day views after a click, and the app's **Overview** tab lists linked customers. **Your spend** is the company's own cost before credits. Requests paid by the customer add nothing to it, and the customer's payments and rates aren't displayed.

**Credentials.** Reading usage from the back end calls for an Admin API credential. An unlink button that goes through `auth.claude.com` would use the app's client authentication, such as a client assertion, a JWT for the app's **Expected audience**.

**Rejected: a usage cutoff built on the Console figures.** They refresh roughly hourly, and a request may need a few hours to appear. They shouldn't be used to stop a customer at an amount the company chooses. That job belongs to the spend caps the customer has.

**Ended links.** For a profile whose status from `GET /v1/user_profiles/{id}` is `disconnected`, the dashboard shows `last_revoked_at` (when the last connection ended) and `last_revoked_reason.type` (why). Two example reasons are `revoked_by_admin`, an unlink by an Admin or Billing member of the customer's organization, and `revoked_by_app_owner`, an unlink by the company's organization or back end.